**Microsoft Foundry hosting options for Claude**

Microsoft Foundry, one of the inference providers that Claude Desktop on third-party (3P) can use, offers Claude models in two hosting options: Hosted on Azure and Hosted on Anthropic. You pick one while configuring the model deployment in Microsoft Foundry. The choice does not change who runs the model. In both cases Anthropic operates the Claude models and handles conversation data as an independent processor for Microsoft, and Anthropic's data use terms apply to your use of Claude through Microsoft Foundry.